Analytics Agent is a plugin listed in the Claude marketplace for answering questions about data. A user asks a question about their own data in plain English, and the plugin returns three things: the number itself, an explanation of how that number is calculated, and an account of what the number is based on.